On a Team plan, monthly API credits for the Claude Platform are claimed a single time on behalf of everyone. One Owner or Primary Owner links a Claude Console organization, and that link claims the pooled credit, which combines the credit for all seats into one balance. The pool has a ceiling of $500 a month. The person claiming also needs the Owner, Admin, or Billing role in the Console organization being linked.